**A colleague told me organization webhooks on the Claude API are generally available and open to any organization. Is that right, or are there exclusions?**

Your colleague is mistaken on both points. Organization webhook endpoints are still in beta, and they are unavailable to any organization that has HIPAA readiness enabled. That exclusion covers calls such as regenerating an endpoint's signing secret with `POST /v1/organizations/webhooks/{webhook_endpoint_id}/regenerate_signing_secret`.

Other organizations don't get access automatically either. Anthropic enables the feature per organization, and until it does, requests return `404`. A regenerate request also needs the `anthropic-beta: webhooks-2026-10-07` header, without which it likewise returns `404`.